**Q: The Anthropic tool pairings look a bit arbitrary to me. Is there a logic behind which tools go together on Claude Platform?**

Yes, the pairs cover complementary stages of a workflow. One tool gathers or discovers, and another processes or acts. Web search finds sources and code execution analyzes them. The text editor reads and modifies files while bash runs tests and builds. Web search surfaces candidate URLs and web fetch retrieves full content for the relevant ones. Anthropic-provided tools are designed to work together, and these combinations are starting points rather than prescriptions. You can mix them to fit your task, for instance by listing web search, web fetch and code execution in one `tools` array.